Terminal value exceeding roughly 75% of enterprise value in a discounted cash flow model earns a yellow flag, and unexplained revenue growth over 100% is flagged too. So are out-of-norm margins for the industry, unrealistic hockey-stick ramps in out-years, EBITDA reaching absurd dollar figures by Year 10, leverage turning negative, and a model that breaks at zero or negative growth or negative EBITDA. These thresholds and edge cases are the model-scope logic and reasonableness tests in Anthropic's `audit-xls` skill (earnings-reviewer plugin, anthropics/financial-services).